A store on the Subbly ecommerce platform can offer a free or discounted first box, free shipping, a free gift product with an order, or a percent or amount off, and it can restrict who may use a code. Creating such coupons and discount codes, changing them and retiring them through an AI assistant is handled in the Claude marketplace plugin Subbly Ecommerce Toolkit by its `subbly-coupons` component.